Proof that a new Slack deployment of Claude is wired up correctly comes from the connected tool's side. If the tool's own audit log shows an action attributed to Claude Tag's account, the check passes. To produce such an entry, an admin gives Claude Tag one small job, such as filing a ticket or creating a draft document in that tool. This single test task is how a Claude Tag setup is verified on day one.